A hospitality software team bought a third-party LLM gateway that they can't modify. It keeps refusing Claude Code requests over pre-release header values and the body fields that go with them. One developer has started sketching a shim to strip those fields by hand.

Claude Code has a setting for this case. When a gateway or its upstream rejects pre-release `anthropic-beta` values or their paired body fields, and forwarding both halves isn't possible, developers set:

```
CLAUDE_CODE_DISABLE_EXPERIMENTAL_BETAS=1
```

Claude Code then stops sending pre-release capabilities together with the `anthropic-beta` values that pair with them.

The variable doesn't strip every `anthropic-beta` value. The values for extended context, interleaved thinking and effort, among others, stay in place, so the team shouldn't expect the header to disappear from requests.